Out of habit from word processors, technical writer Hana hits Ctrl+S every few sentences. In Claude Code that key stashes her current prompt by default, so her drafts kept getting put aside. She also wanted Ctrl+E to open long prompts in her own editor.

Both changes belong in Claude Code's keybindings file, `~/.claude/keybindings.json`, which the `/keybindings` command opens. Mapping a keystroke to an action name binds it, and mapping a keystroke to `null` unbinds it:

```json
{
  "bindings": [
    {
      "context": "Chat",
      "bindings": {
        "ctrl+e": "chat:externalEditor",
        "ctrl+s": null
      }
    }
  ]
}
```

The `Chat` context is the main chat input area. There, `Ctrl+E` now runs `chat:externalEditor` and opens an external editor, while `Ctrl+S` is unbound. Claude Code picks up the saved file without a restart.